On Monday, a developer at a language school tried one Claude model on last week's student essays. On Wednesday he reworded the prompt and tried another model on a fresh batch. The second scored higher, and he can't tell whether the model, the prompt, or the essays made the difference.

An eval that compares Claude models avoids this by holding everything else still. He fixes one set of cases, each an essay paired with the answer he expects, and one prompt. Every model then runs on the same cases with the same prompt, so the model is the only thing that changes from one run to the next.

Claude Academy's fictional Meridian example does exactly this: its 50 reports went through one prompt on Claude Haiku 4.5, Claude Sonnet 5, and Claude Opus 5.